**Q: Did changing MCP's default JSON Schema version open up any security risks I should review?**

SEP-1613 identified no specific security implications. This Model Context Protocol (MCP) proposal, created 2025-10-06 and now Final, established JSON Schema 2020-12 as the default dialect (the version assumed when a schema has no `$schema` field) for embedded schemas such as tool `inputSchema` and `outputSchema`.

The proposal described the change as a minor security improvement. When clients and servers assume different schema versions, their validation results can mismatch, and a stated default reduces that ambiguity and makes behavior more predictable. It also advised implementations to use well-maintained JSON Schema validator libraries and keep them updated. As a Final SEP, it records the design as accepted; the current MCP specification holds the authoritative requirements.